**How many tools can one MCP server offer?**

Authors sizing a Model Context Protocol (MCP) server, and users connecting a server with many tools, have no set number to stay under in Claude Code. The constraint to plan around is how much room the context window has available. That context window budget is the practical limit, because Claude Code imposes no fixed cap on tools per server.